**Q: Can our users start a long turn in an SSH remote session, close Claude Desktop, and have it finish?**

They can if you give the Claude Code engine a credential that lasts longer than the turn. Other disconnect effects remain, so the turn can still stop at a permission prompt, for example. Weigh the risk first, because this runs counter to the advice to prefer short-lived tokens. The engine keeps the credential on every host that your `sshHostAllowlist` admits and where a user has started a session. Anyone who copies it from the host gets a credential that still works after the engine has ended, until it expires or you revoke it at your provider or gateway.